`production_wo` is the field in the claude-for-manufacturing plugin's NCR contract that holds the production work order on a nonconformance report (NCR). It is paired with `production_wo_verbatim`, is a string or null, and is marked "Degrades." The contract states that the field is never named `work_order`, giving as its reason that a maintenance work order is a different record.